ZDR, short for zero data retention, is a data handling status for which Claude's PDF support is eligible. PDF support is the Claude Platform feature that lets Claude work with the text, charts, pictures and tables in a PDF. The eligibility has a qualification: restrictions apply to Covered Models. The endpoint to which the data handling eligibility of PDF support applies is `/v1/messages`.